Retention, model training and Anthropic's own access to customer data were announced topics under the heading of how Cowork and its connectors handle client data and personally identifiable information (PII). A second announced topic concerned administrators: which controls they get over connectors and plugins, spanning read versus write access, permissions and their revocation. Both appeared on the agenda Anthropic published for "Claude for Financial Advisors: Your Cowork Security and Compliance Questions, Answered," a webinar dated October 20, 2026.